After ten years of building original chemistry labs, a teacher hesitates to paste them into an AI tool. He wants to know whether his material will end up training a model and who owns the revised versions. Under the K-12 terms of Claude for Teachers, Anthropic will not train its models on his inputs (what he submits) or his outputs (what Claude produces for him). All rights to the inputs stay with him, and the outputs are his property.

By creating a Claude for Teachers account, he becomes the "Controller" of the submitted data: he decides how it is used and may access or delete it whenever he chooses. Anthropic acts as the "Processor" on his behalf, handling the data only according to his instructions and only to provide the Claude service.